After moving a chess coaching app to Claude Opus 4.7 (`claude-opus-4-7`), a developer finds the "how Claude reasoned" pane blank. Thinking is on and the stream still contains reasoning events, but they hold no words.

The cause is the thinking display setting, which determines what text `thinking_delta` events carry in a Claude Messages API stream. The value `"omitted"` gives no text, and it is the default on Claude 4.7 and later models and on Claude Mythos Preview. Unless the app chooses another value on those models, an empty pane is expected.

To fill the pane, he needs the display value `"summarized"`, which gives a summary of Claude's reasoning. Its timing depends on the model: the summary either streams while Claude thinks or arrives after the reasoning ends. The pane should cope with both, since it may remain empty until the reasoning is over.